**Q: I've got one software peer group and one healthcare peer group to build. How does Anthropic's comps-analysis skill change the metrics for each?**

The comps-analysis skill in Anthropic's financial-services repository gives each industry its own additions and emphases for a comparable company analysis. For Software/SaaS, it says to add ARR (annual recurring revenue), Net Dollar Retention and CAC (customer acquisition cost) Payback Period, and to emphasize Rule of 40, FCF (free cash flow) margins and gross margins above 70%. For healthcare, the additions are R&D/Revenue, pipeline value and regulatory status, while the emphasis falls on EBITDA margins, growth rates and reimbursement risk.